Checking real availability, comparing favourite properties and booking a UK holiday cottage in a single place is what one plugin listing in the Claude marketplace promises. The same listing claims clear pricing and verified reviews, and says the range runs from romantic hideaways to big family stays, on the coast and in the countryside. The plugin described this way is Cottages.